Several situations put a workspace beyond a Developer API key's reach: the key is limited to a different workspace, the workspace doesn't exist, or the owner of an organization-scoped key has no access to it. Naming such a workspace in the `anthropic-workspace-id` header of a Claude API request produces an error that shows a UUID in place of the `wrkspc_` ID that was sent. That error is a 404 `not_found_error`, worded ``Workspace `<uuid>` not found.``